A freelance translator bills clients by the hour and keeps her hours in Toggl Track. Every Friday she needs to know where the week went, and she would like to handle her timekeeping through Claude. The Claude marketplace has a plugin for this, called Toggl Time Tracker.

Its listing describes it in one line: "Track time and pull reports from Toggl Track — start/stop timers, log hours, weekly summaries". That line covers both parts of her routine. Starting and stopping timers and logging hours record the work itself, and the reports and weekly summaries answer her Friday question.

To get it, she opens the Toggl Time Tracker page at https://claude.com/marketplace/plugins/toggl-time-tracker and selects "Add to Claude", which opens in a new tab.